**Q: Our logs show a pattern: short `claude-mythos-5-1` jobs pause and resume fine, but the biggest ones vanish at roughly 30 minutes with no token. Resumable Messages is on, and we use Claude Models on Google Cloud (Anthropic managed). Bug in our code?**

Check the platform's cutoff before your code. Requests on Claude Models on Google Cloud (Anthropic managed) can end after 30 minutes, and a request that ends this way has no resumption token. If you haven't changed the server timeout, it's 60 minutes, so the API's own pause never gets a chance to happen. Add the top-level field `server_timeout_minutes` with a value from 15 to 29, alongside the beta header `resumption-2026-10-08`. A turn that then stops with `stop_reason: "server_timeout"` and has a token is resumed like a `max_tokens` stop.